Before a workshop, an instructor wants a checklist so that students can try Anthropic's Long-Horizon Coding Agent Demo, the archived re:Invent 2025 system that builds full-stack apps from GitHub issues. Each student needs an AWS account with access to Bedrock AgentCore, a GitHub repository with Actions turned on, Docker on their own machine, and the AWS CLI and CDK configured. They also need the `agentcore` CLI:

```bash
pip install bedrock-agentcore
```

One trap belongs on the checklist. The demo's README notes that the `agentcore launch/push/build` subcommands are broken, so students who try to launch, push or build through that CLI will be using commands that do not work. The README tells them to use the repository's `make` targets instead, such as `make deploy-infra` and `make create-runtime`.